**Q: Housing intake defaults in claude-for-legal's clinic plugin: what's on the list?**

Five topics make up the default housing list in the `/legal-clinic:client-intake` skill of Anthropic's legal-clinic plugin, which applies when the clinic has supplied no housing template. The first is the type of housing: private, subsidized or public. Next comes what happened, with the examples of a notice received, a lockout, a conditions problem or a deposit dispute. The third topic is lease terms and payment history. Habitability issues follow, including repairs requested, the landlord's response and documentation. The list closes with timeline urgency, meaning the notice date and the court date if there is one.